**Two Allows and a Deny guard the transcripts and review roles**

A caller of either role in an Enterprise Frontier Safeguards (EFS) bucket setup on Amazon S3 must match `aws:PrincipalOrgID`, use one of the role's `sts:SourceIdentity` values, fit its caller ARN pattern and not be a role under a path. Meeting those four tests permits `sts:SetSourceIdentity`, through `AnthropicRolesNameTheirPurpose`. Adding the right `sts:ExternalId` permits `sts:AssumeRole`, through `AnthropicRolesAssumeWithExternalIdAndPurpose`. The third and last statement of the trust policy in the review-only Terraform copy is a Deny on `sts:AssumeRole` called `OnlyNamedRolesMayRemove`.